Credential IDs in a Claude Tag Bundle, the values that begin with `apc_`, identify the stored credentials that Claude uses to reach outside services from Slack. Such an ID stays the same or changes depending on the route by which the secret is swapped. An update through the Claude Tag API (beta, available to Claude Enterprise organizations only) leaves it as it was. When a person replaces the secret in claude.ai, the credential receives a new ID.